Setting up a Telegram or Discord bot takes several steps, and you may want to see how a channel plugin works in Claude Code before doing that work. A channel is an MCP server that delivers events to your open session, and the feature is in research preview. For a practical trial of the plugin flow with no real platform connected yet, use the fakechat quickstart.